# Troubleshooting the Promptfoo summarization suite in claude-cookbooks

The `evaluation` directory of the summarization guide in Anthropic's claude-cookbooks repository runs its tests through the Promptfoo evaluation tool. The cases below cover what to check when a run does not go as expected.

**If you see "python: command not found":** Promptfoo runs `python` in your shell by default, and this error appears when no python binary is present. Override the binary with the `PROMPTFOO_PYTHON` environment variable. It accepts a path, such as `/path/to/python3.11`, or the name of an executable in your PATH, such as `python3.11`.

**If the custom evaluations do not run properly:** confirm that their two additional Python dependencies are installed.

```
pip install nltk rouge-score
```

**If rate limits are a concern:** the evaluation README warns that the full suite may require higher than normal rate limits, and it suggests running only a subset of tests in Promptfoo.

**If some tests fail on a first run:** that outcome is expected. Not every test will pass out of the box, since the authors designed the evaluation to be moderately challenging.

**If you want to see results for another model or setting:** go to the providers section of `promptfooconfig.yaml`, the suite's configuration file. Different Claude versions and their settings are configured there, which allows testing across multiple models or with varying parameters, for example different `max_tokens` or effort settings.